User satisfaction with a drafted section is what ends the editing loop. Until then, Claude turns each round of feedback into targeted changes applied through `str_replace`, and reprinting the full document is ruled out. A user working in a file gets a simple confirmation that the edits are done, while one working with an artifact gets its link after every edit. These rules make up the Iterative Refinement step in Stage 2 of Anthropic's doc-coauthoring skill, in the anthropics/skills repository on GitHub.